**Q: Which accounts get hit when booking periodic depreciation, according to Anthropic's journal-entry-prep skill? And does that cover intangibles too?**

It covers both tangible and intangible assets. The journal-entry-prep skill in Anthropic's Finance & Accounting plugin (GitHub repository anthropics/knowledge-work-plugins) gives one typical entry for periodic depreciation expense:

- Debit: depreciation/amortization expense, by department or cost center
- Credit: accumulated depreciation/amortization

The expense side is broken out by department or cost center, and the credit goes to the accumulated account. Because the skill assists with journal entry workflows without providing financial advice, a qualified financial professional should review the depreciation entry before it is posted.